An agent sees one continuous conversation when all messages sharing a `session_id` land on the same pod. That pod is assigned on the ID's first use, either claimed from the pre-warmed standby pool or spawned when the pool has none left. Messages go out as `POST /sessions/{session_id}/messages` with a body like the one below, unchanged from Tiers 1 and 2:

```
{"prompt": "What tools do you have?"}
```

Only the base URL differs, along with a mandatory `Authorization: Bearer` token naming the calling tenant. This is how the gateway behaves in the Claude Agent SDK hosting cookbook's Kubernetes tier.